"Show a screenful, then fetch more only when someone asks" is the requirement for a command-line tool at an indie game studio, where writers review bulk Claude jobs that generate item descriptions. A plain `for` loop over the listing is wrong here, because iterating a `list()` result in the Anthropic Python SDK walks through all pages automatically.

Manual pagination fits. The page object returned by `list()` offers three methods for moving through results under the program's control: `has_next_page()`, `get_next_page()` and `next_page_info()`. For the studio's Message Batches (asynchronous groups of Messages API requests):

```python
first_page = client.messages.batches.list(limit=20)
for batch in first_page.data:
    print(batch.id, batch.processing_status)

if first_page.has_next_page() and input("More? ") == "y":
    second_page = first_page.get_next_page()
```

The tool checks `first_page.has_next_page()` before calling `first_page.get_next_page()`, and `first_page.next_page_info()` is also available.